A homeowners' association secretary pastes the 20-page bylaws into a prompt for Claude and asks about the rule on fence heights, which happens to sit on page 11. He expects any page to be equally easy to find, since the entire text is right there.

Position changes the odds. With a 20-page document pasted into a prompt, a large language model is more likely to miss something on page 11 than something on page 1 or page 20. This is context degradation at work: the beginning and end of a long context receive more weight, and the middle receives less. A miss is more likely, though not certain. He can help Claude by deciding what to include and what to cut, for instance supplying the pages on fences instead of all twenty, so the relevant rule is no longer buried in the center.